**Claude picks a Skill by matching keywords in my request against the description, and only one runs at a time, correct?**

Neither part is right, according to Anthropic's November 19, 2025 article on creating Skills, which are custom instructions that extend Claude's capabilities for specific tasks or domains. The article says Claude evaluates the request against skill descriptions using semantic understanding and determines contextual relevance. It states explicitly that the process is not keyword matching. It also says more than one skill can activate for the same request when the skills address different aspects of it.